A coding assistant has run steadily at standard speed on the Claude API for months. The developer switches all traffic to `speed: "fast"` on the same model, assuming the established volume carries over, and sees 429 errors from growing too quickly.

These come from a ramp limit, the cap on how fast an organization's token usage on a model can rise. Fast mode usage has ramp limits of its own, kept apart from those for standard-speed usage of that model. The traffic should be moved over gradually.

Two other rules matter when planning the move. Ramp limits can apply to any model, so none should be assumed exempt. Input tokens and output tokens are also counted separately, which means the developer needs to watch the growth of each one and not a combined total.